**Leaving out a system the business does not have**

Some businesses lack a system entirely, which anthropics/commerce-agents treats differently from a system that is merely not wired yet. The missing system is made absent. Its prompt lines and tools disappear from the Messages API runtime, the Agent SDK toolset and the MCP server, the role's executor refuses the removed names, and dependent skills wait in `skills/_staged/`. After that, the deployment's prompt bytes stay fixed. The tool removal is tied to `absent_tools()`, and it follows from turning off an `enable_*` switch on the role's config.